**Access Transparency and Claude Science**

Access Transparency records don't cover the Claude apps, and Claude Science is included in that exclusion. Anthropic does log its personnel's access to retained Claude Science content, as the Data Processing Addendum describes, but that activity falls outside what Access Transparency records cover. The standalone Claude Science desktop app closed on December 16, 2026 (January 8, 2027 for Enterprise), and Claude Science is now in Claude.